**Why did the last Claude Code turn miss the prompt cache?**

After a prompt cache miss, Claude Code v2.1.260 and later can often point to a reason. A change to the loaded tools, for instance, may be reported as `likely cause: tool definitions changed`. The explanation covers the last miss, and it is shown only if Claude Code can work out what probably triggered it. To read it, run `/usage` and look at the `Prompt cache (main)` line in the Session block.